**Q: Surely an Admin API key is enough to edit a federation issuer through the Claude API? It's an organization-level change, so that's the credential I planned to put in my script.**

It won't work for this call. The beta Update Federation Issuer endpoint (`POST /v1/organizations/federation_issuers/{federation_issuer_id}`), which edits an external OIDC identity provider that your organization trusts, does not accept Admin API keys. It requires an OAuth access token carrying the `org:admin` scope. There are two ways to get one: log in with the command below, or obtain the token through a workload identity federation rule. Send the token in the `Authorization: Bearer` header of the request.

```bash
ant auth login --scope org:admin
```

Some issuers may additionally need a Console session, namely those backing a rule whose scope is neither `workspace:developer` nor `workspace:inference`.